**`client.beta.messages.create` with caching, thinking, effort and context management**

`client.beta.messages.create` in Anthropic's Python SDK carries several cost-related settings at once in the Claude Cookbook's cost optimization notebook (August 9, 2026). Top-level `cache_control` turns on prompt caching, `thinking` is adaptive, `output_config` sets medium effort, and `max_tokens` is 4096. `SONNET` is the notebook's Sonnet model ID, `system`, `TOOLS` and `messages` hold the prompt, tools and conversation, `betas` lists beta flags, and `edits` lists context management edits.

```python
r = client.beta.messages.create(
    model=SONNET,
    max_tokens=4096,
    system=system,
    tools=TOOLS,
    messages=messages,
    cache_control={"type": "ephemeral"},
    thinking={"type": "adaptive"},
    output_config={"effort": "medium"},
    betas=betas,
    context_management={"edits": edits},
)
```